**Response headers are the only programmatic view of Claude API rate limits, right?** *I've been firing dummy requests just to read them.*

There is a dedicated option: the Rate Limits API. It reads the current rate limits of your organization and of its workspaces, so you don't need throwaway model calls to look them up. It also writes in one place, letting you set workspace rate limits from code.

Keep two boundaries in mind. A workspace limit can't raise the organization's limits; for a higher organization limit, use **Request tier increase** on the Claude Console's Rate limits page. And Claude Platform on AWS doesn't offer per-workspace rate limit configuration. Headers such as `anthropic-ratelimit-requests-remaining` remain useful for tracking usage as requests go out.